With the Claude API as its inference provider (the service answering model calls), a self-hosted Claude Managed Agents server tags each model call with up to three IDs that it generated. The session being served appears in `anthropic-managed-agents-session-id`. That session's agent appears in `anthropic-managed-agents-agent-id`, and its environment in `anthropic-managed-agents-environment-id`. A server configured with a different inference provider never sends these headers.